Getting a link to a Claude conversation onto the clipboard takes two clicks: first open the sharing pop out, then press "Copy link." The pop out normally opens from the control labeled "Share" at the chat's top right. Some views don't show that control, and in that case the user opens the "···" three-dot menu next to the title of the chat and picks either "Share session" or "Share chat."